**Format and limits of `ANTHROPIC_CUSTOM_HEADERS`**

`ANTHROPIC_CUSTOM_HEADERS` holds extra HTTP headers for Claude API requests made by the `ant` CLI, written as `Name: value` with one header on each line. A proxy or gateway that requires a header is a typical reason to set it. The variable needs the latest version of `ant`, and `--debug` shows the headers a command sends. On Claude Models on Google Cloud (Anthropic managed), the CLI ignores it, so custom headers are not available there.

```bash
ANTHROPIC_CUSTOM_HEADERS="X-Team: docs
X-Environment: staging" ant models list
```